Some answers in Anthropic's Verification Portal aren't simple to edit afterward, and one may need a support request to change. It concerns whether a cloud account serves internal use or customer use. The portal can pose that choice at the moment you link the account while completing your company's application for Enterprise Frontier Safeguards, which is in beta, so know how the account is used beforehand.